"Securing the frontier: How JetBrains evaluates and deploys Claude Fable 5" is an interview that Anthropic published on claude.com on August 13, 2026. Its subject is Vladislav Tankov, introduced in the article both as JetBrains Agent Systems CTO and as CTO at JetBrains. Tankov discusses how JetBrains evaluates new models, when his team chooses Claude Fable 5, and how he thinks about safeguards and data retention when working with frontier models.